**I heard the Claude app has a mode where chats stay out of your history. I assumed it launched only for Team and Enterprise customers, the way memory did. True?**

That assumption is mistaken. The mode is called Incognito chat, and Anthropic made it available to all Claude users when introducing it on September 11, 2025. It was announced together with memory, the feature that lets Claude remember projects and preferences across conversations, and memory was the part that began with Team and Enterprise plans only. An Incognito chat has two defining properties: it does not appear in your conversation history, and it does not save to memory.